`role` is the field of a Message returned by the Claude Messages API (`POST /v1/messages`) that gives the conversational role of the generated message. Its value is always `"assistant"`, which is also its default. Input messages in the request's `messages` array can use either the `user` or the `assistant` role, but the generated Message has only the one value.

```json
{
  "role": "assistant"
}
```